**Independent reviews from a single agent definition**

Several separate looks at the same code change do not require several reviewer definitions in Claude Managed Agents (beta). The lead gives an identical brief, such as the changed file paths and the invariants that must hold, to multiple read-only reviewer threads. Those threads run in parallel in the shared container, each with a fresh context window, and only their reports return. All of them come from repeated spawns of one rostered agent, whose ID appears in the `predefined_agents` list of the lead's `subagents` block.